**Which Google service captures what we send to Claude and what comes back? And could adjusting it knock out data sharing?**

Use Agent Platform's request-response logging service. It logs prompts and completions for Claude Models on Google Cloud (Google managed), and turning it on gives neither Google nor Anthropic any access to your content.

Your second worry is reasonable. Data sharing, which gives Anthropic access to prompts to Claude Opus 5.6 and its responses, is a separate setting from logging. When a `setPublisherModelConfig` request changes logging, set `updateMask` to `loggingConfig` in that request so that data sharing stays on.